**I want to animate things in a Zoom immersive layout. How should I time the frames?**

Use `requestAnimationFrame`. That is the recommendation for animations in the performance tips of the Zoom plugin's immersive-mode example, which lives under `partner-built/zoom-plugin` in the anthropics/knowledge-work-plugins repository. Immersive mode is part of the Zoom Apps SDK Layers API: the app takes over the entire meeting video area and positions participant video, background images and web content itself. The animation tip opens the plugin's list of performance tips. Another item on that list advises minimizing `drawImage` calls by batching updates, which is worth keeping in mind if your animation involves images.